A beekeeping-log assistant's developer upgraded her Python interpreter and the SDK over lunch, expecting the eval runner to object. It ran without complaint. She was using `/claude-api hillclimb`, the flow in which Claude improves an app round by round against a fixed eval.

That silence matches how the eval scaffold's harness-integrity gate works. The gate is a change detector built on one hash, and the hash has three inputs: the runner's own file, any lockfile beside the runner or in the directory it is run from, and the files named in `_state.json.harness_paths`. Interpreter versions, SDK versions, `node_modules/` and unlisted files fall outside it and can change without triggering anything. To have a grading file watched, she adds it to `harness_paths`. For dependencies, she pins them with a lockfile.